**Comparing the three ways a Zoom App reaches data**

Zoom Apps must satisfy security requirements to be approved for the Zoom Marketplace. The Zoom Apps SDK security guide in the partner-built Zoom plugin (anthropics/knowledge-work-plugins repository) addresses required HTTP headers, CSP (Content Security Policy) configuration, cookie security and token storage, and it also sorts data access into three layers.

| | SDK (contextual) | REST API (server-side) | `X-Zoom-App-Context` |
|---|---|---|---|
| **Data** | Meeting context, user info, UI controls | Full Zoom API: users, meetings, recordings | User identity, meeting info |
| **Authorization** | `config()` capabilities | OAuth access tokens | Client secret decryption |
| **Risk** | Low, scoped to the current context | Medium, broader data access | Low, read-only identity |

The two low-risk layers are rated low for different reasons. SDK access is confined to the current context, whereas `X-Zoom-App-Context` yields identity information that is read-only. The REST API is the only layer rated medium, because it reaches a broader range of data.

That layer is also the one authorized by OAuth access tokens, and the guide is firm about where tokens live. They stay on the server and are never placed in localStorage, sessionStorage or cookies in the frontend.

The principle of least privilege, meaning that an app asks for no more access than it uses, bears on two of these authorization methods. A Zoom App should request only the OAuth scopes that it actually needs, and likewise only the SDK capabilities that it actually needs.